# Worked Example: A Decision Query in the Enterprise-Search `search` Skill

The README of Anthropic's enterprise-search plugin (repository anthropics/knowledge-work-plugins) uses the question "What did we decide about the API redesign?" This page follows that question through the instructions the plugin's `search` skill gives Claude.

The question suits the skill, whose triggers include "what did we decide on...", "find that doc about..." and "where was the conversation about...", as well as any hunt for a decision, document or discussion that could sit in chat, email, cloud storage or a project tracker.

Parsing comes first. The skill asks for intent, entities, time constraints, source hints and explicit filters. Here the intent is a decision and the entity is the API redesign project; no date, source hint or filter appears.

Claude is then told to launch every sub-query at once, never waiting on one source before starting another, and to record timestamps, authors, links and source type for each result. A source that returns an error gets noted, and the remaining searches continue.

In the README's example, chat yields a #engineering thread from Tuesday, email a follow-up from Sarah with the spec, and cloud storage an updated design doc. Deduplication treats overlapping material like this as one group, not as separate hits, and prefers the most authoritative or complete version.

A decision query calls for a direct answer followed by sources:

```
[Direct answer to the question]

Sources:
- [Source 1: brief description] (~~chat, #channel, date)
- [Source 2: brief description] (~~email, from person, date)
```

The placeholders `~~chat` and `~~email` stand for the connected chat and email tools. An exploratory question would instead get a summary with "Found across" counts and "Key sources", and a "find" request would get the item plus "Also found" items.